**Quick reference by goal: streaming results and tool input in the Claude API Go SDK**

**Goal: get the full reply from a plain stream.** Create the stream, defer its close, start with an empty message, accumulate every event, and test the stream's error at the end.

```go
stream := client.Messages.NewStreaming(ctx, params)
defer stream.Close()
message := anthropic.Message{}
for stream.Next() {
    if err := message.Accumulate(stream.Current()); err != nil { log.Fatal(err) }
}
if err := stream.Err(); err != nil { log.Fatal(err) }
```

The complete response is then in `message.Content`.

**Goal: get the last message when tools are involved (beta).** The streaming tool runner, returned by `client.Beta.Messages.NewToolRunnerStreaming`, builds messages and runs tool calls itself. Call `runner.LastMessage()` after the loops over `runner.AllStreaming(ctx)` have ended.

**Goal: show text while the runner works (beta).** Put `fmt.Print(event.Delta.Text)` in the inner loop with no condition around it. Events other than text deltas leave that field empty.

**Goal: turn on `EagerInputStreaming` for a runner tool (beta).** Describe the tool once more. Besides passing it to the runner, add a `BetaToolParam` to `params.Tools`, where `params` is the runner's `BetaMessageNewParams`. The entry carries the `EagerInputStreaming` field together with what the tool's `Name()`, `Description()` and `InputSchema()` return.

**Goal: be sure that the tool's input is well formed (beta).** Write the check in the handler, the code that receives the input. Supplying `InputSchema()` doesn't make the runner compare the input with it, so code that uses `EagerInputStreaming` cannot assume a match.